Two region codes, `us01` and `eu01`, are the choices for where a Zoom Virtual Agent web embed is deployed, according to the Zoom plugin's virtual-agent skill in the anthropics/knowledge-work-plugins GitHub repository. Whichever deployment region applies is recorded in the variable `ZVA_ENV`, which the skill lists under Web Embed Runtime. For a deployment in `eu01`, the setting would be:

```bash
export ZVA_ENV="eu01"
```